Eight programming languages have an Anthropic library for reaching the Claude API, the RESTful API at `https://api.anthropic.com`. A PHP web application, a Go service, a Java or C# backend, a Ruby script, a TypeScript tool, and a Python program are each matched by one, and so is a Rust project. These libraries are the Claude API client SDKs. Only one of the eight is marked as beta, and that is the SDK for Rust.